Up to 100 organization members can be named at once when narrowing a spend-limit report in the public beta Anthropic Terraform provider. Members are specified by their tagged user IDs, which look like `user_...`. Supplying a list with no entries selects no one, since it matches nothing. The argument that takes these IDs is `user_ids`, an optional setting of the data source `anthropic_beta_effective_spend_limits`.

```hcl
# Matches nothing
data "anthropic_beta_effective_spend_limits" "nobody" {
  user_ids = []
}
```